**Fifty separate tasks, one rough total**

Kofi, a solo game developer, runs an agent once per level file to check dialogue consistency. Each run starts fresh. After the batch he wants a rough idea of the whole afternoon's spend, but the last number printed covers only the last file.

That is how the Claude Agent SDK scopes independent calls. When `query()` calls use no `resume` or `continue` option, each call's results cover that call alone, and combining them is the app's job. In TypeScript or Python, Kofi keeps the last `total_cost_usd` from each call and adds it to his own running sum.

Taking the last value matters because a call can yield more than one result, each carrying the call's running total. A zeroed result from a crash should be skipped. The combined figure is still a client-side estimate, fit for approximate budgeting but not for billing end users or triggering financial decisions.